**Our network admin exported the forward proxy's CA with its key attached and asked if that's what I need for the MCP tunnel images. Is it?**

Ask for a version without the key. The file added to Claude Enterprise MCP tunnel images must contain the forward proxy's certificate authority (CA) certificate in PEM format and nothing more: no private key, and no other CA.

Name it `forward-proxy-ca.crt` and save it in an empty directory. The Dockerfile goes in that same directory and copies the file into the image with this line:

```dockerfile
COPY --chmod=644 forward-proxy-ca.crt /etc/ssl/certs/forward-proxy-ca.crt
```

This work is needed only when the forward proxy intercepts TLS on an image's connections.